**Where the path to a bundled plugin begins**

Kwame, a backend developer, copied his plugin into `my-marketplace/plugins/my-first-plugin`. The file that lists it lives one folder over, in `my-marketplace/.claude-plugin/`, so his instinct is to climb up a level with `..` before pointing at the plugin.

That instinct is wrong for a Claude Code plugin marketplace. In `marketplace.json`, a plugin entry's relative `source` is written from the marketplace root, which is the directory that contains `.claude-plugin/`. Here the root is `my-marketplace/`. Because the path doesn't start inside `.claude-plugin/`, there is nothing to climb out of, and `..` must not be used to leave it. His entry reads:

```json
{
  "name": "my-first-plugin",
  "source": "./plugins/my-first-plugin"
}
```

He confirms it with `claude plugin validate ./my-marketplace`, whose last line reads `✔ Validation passed` for a valid file.